**Watching a stream or viewing metrics in a Claude chat**

DASH or HLS playback can be streamed right inside a Claude conversation, and ad metrics and QoE (quality of experience) metrics can appear there as interactive charts. According to Bitmovin's listing in the Claude marketplace, both are made possible with MCP Apps, and the integration that provides them is the Bitmovin connector.